Drivers ask a car maker's in-app assistant about warning lights, and each reply can point to the passage of the owner's manual it drew on. The developer wants to stop paying full price for the manual on every question.

Claude's citations feature and prompt caching work together on the Messages API, provided the right block is cached. Citations are sub-content blocks, so they cannot be cached directly. The top-level document content block holding the manual, which the citations refer to, can be cached, and `cache_control` goes there.

The app's "show page references" switch needs care. Enabling or disabling citations modifies the system prompt, which invalidates the system cache and the messages cache, including a manual cached in the messages. The tools cache stays valid. Keeping citations in one state for a whole conversation avoids rewriting those two levels.